# Timeline: version and date thresholds in Zoom Client View

Three rules of the Zoom Meeting SDK Web Client View depend on a version number or a date. Client View is the full-page meeting interface operated through `ZoomMtg`, and the thresholds are recorded in the `zoom-meeting-sdk-web-client-view` skill of the partner-built Zoom plugin for Claude.

**Version 2.8.0 and later: 720p by default.** The `ZoomMtg.init()` option `enableHD`, which enables 720p video, defaults to `true` from this version. Its companion `enableFullHD` enables 1080p for webinar attendees and has a default of `false`, with no version condition listed.

**Version 5.0 and later: a prefix in the signature.** `ZoomMtg.join()` requires `signature`, an SDK JWT that comes from the backend. From v5.0 it must include the appKey prefix. The other three required parameters carry no version note. They are `meetingNumber`, which accepts a string or a number and identifies a meeting or webinar, `userName`, which is the display name, and `passWord`, which holds the meeting password and is written with an uppercase W.

**March 2026 and later: the App Privilege Token.** The `join()` parameter `obfToken` carries this token and is required from March 2026 onward.

**Rules tied to the situation instead.** The other authentication parameters of `join()` depend on who is joining and what kind of session it is:

| Situation | Parameter | Content |
|---|---|---|
| Starting as host | `zak` | Host's Zoom Access Key |
| Registration required | `tk` | Registrant token |
| Webinars | `userEmail` | User email |